Two size thresholds, 1 KB and 24 KB, explain why the data inside a hillclimb eval report on Claude Platform can look different from `state.json`. A tool payload over 24 KB is clipped and points to the trace file. A string of at least 1 KB that recurs across transcripts is kept as a single copy in the embed-only `strtab` map. Both rules describe the same artifact, the `report.html` embed.